Some Zoom OAuth values should be generated at runtime and kept in secure storage, and they are not counted among the standard `.env` keys. The Zoom plugin for Claude, located in the `anthropics/knowledge-work-plugins` GitHub repository, draws this line in its OAuth environment variables reference. Three values fall on the runtime-only side:

```
ZOOM_AUTH_CODE
ZOOM_ACCESS_TOKEN
ZOOM_REFRESH_TOKEN
```